Finding the right privacy guidance from Anthropic starts with knowing whether a product counts as commercial or consumer, because the Anthropic Privacy Center distinguishes the two groups. A developer who sends requests through the Anthropic API is using a product on the commercial side of that line. The same is true for someone using Claude for Work.